**I want to draw a decision tree for the `reach` field on plugin versions. What are the branches?**

`reach` in the Claude Enterprise Plugins API summarizes how far a version reaches on members' machines and beyond. Evaluate it top-down:

1. Does the version declare an MCP server, a CLI, or something that counts as one? Then it is `remote`, whatever else it declares.
2. If not, does it meet a privileged condition (a hook or an LSP server, for example), or was the server unable to rule one out? Then it is `privileged`.
3. Otherwise it is `contained`, typically a plugin of only skills, commands, and agents with no file meeting a privileged condition.

Add a separate leaf for `null`, which some versions show and which means unclassified.